A university's IT group uses the same course-catalog instructions in three places: a student portal built on the Claude API, staff sessions on claude.ai, and developers' work in Claude Code. People have edited each copy by hand, and the three now disagree about course numbering.

The instructions are a custom Agent Skill, and custom Skills on Claude Platform do not sync across these surfaces. Each one needs its own uploads and management, so a fix made in one place does not reach the others.

The group should maintain the Skill source files in Git as the single source of truth. It reconciles the three copies into one tracked folder holding `SKILL.md` and any bundled files. Because it deploys to multiple surfaces, it also has to implement its own synchronization process, one that carries each approved change from the repository to the API, claude.ai and Claude Code.